A wholesale bakery's ordering console shows staff a list of pending jobs. After an error that strikes just as the agent wakes up, the developer needs to decide whether to keep that list or clear it.

The idle event gives the answer. In Claude Managed Agents (beta, header `managed-agents-2026-04-01`) with async tools, the jobs are scripts whose calls can wait on the developer. An `exhausted` error (a `session.error` event whose `retry_status` has the type `exhausted`) from outside a model request can come as a thread starts to run again. The thread then goes idle in one of two ways:

| Idle event has | Open scripts |
| --- | --- |
| `requires_action` | Stay open, and the input just sent stays unread until the next input |
| `retries_exhausted` | All end when the thread next runs, even those that wait on the developer |

The console keeps the jobs in the first case and marks them as ending in the second.